A sales consultant's team submits meals and hotel stays on expense reports, and she suspects that plenty of them have no slip attached. Before counting them as deductions she wants to know how large the gap is.

Anthropic's Small Business plugin addresses this in its tax-season-organizer skill, which uses Expensify as read-only search. In quarterly mode Claude takes category-grouped expense totals for the deduction side of the US federal tax estimate. The skill also calls receipt substantiation "a first-class filter": Claude searches for expenses with no receipt attached and reports both the total and the count. The accountant acts on that line, because an expense without a receipt is a deduction that may not hold.

If the consultant also asks for a contractor list, Expensify is the wrong place. It does not carry contractor payee detail suitable for a 1099 list, so the skill does not build one from it.